On three products, a customer-managed encryption key (CMEK) protects a workspace: Claude Platform, Claude Platform on AWS, and Claude Models on Google Cloud (Anthropic managed). The key is your own, kept in your cloud's key management service, and it wraps the data keys Anthropic encrypts with. One such key can serve several workspaces. Exactly which data it protects is a separate matter that also varies by product.